At an online tutoring company, support lead Hana hears two kinds of complaint. Some students say only their sound or picture is off, while others say the whole connection seems bad. She asks her developer whether one test has to cover both cases.

It doesn't. The Zoom Probe SDK explicitly separates targeted checks from its comprehensive network probe. The partner-built Zoom plugin for Claude, in anthropics/knowledge-work-plugins, confirmed this pattern when it validated the `zoom/probesdk-web` sample.

The targeted checks are `diagnoseAudio` for audio and `diagnoseVideo` for video. The comprehensive network probe is `startToDiagnose`. Hana's developer can therefore offer an audio or video check for the first group and the full network probe for the second. In both cases the confirmed lifecycle begins with `Prober` initialization, and the staged diagnostics follow.